Cache diagnostics is a Claude API feature for investigating unexpected prompt cache misses. You supply the `id` of your previous response, and the API compares that earlier request with the current one. Its report names the part of the prompt prefix (the beginning of the prompt, which caching reuses) where the two diverged: the model, the system prompt, the tools, or the message history. With that location known, you can fix the root cause instead of guessing.